# Questions and Answers: The `skills` Array in Claude Managed Agents

**Where does a skill get attached?**
On the agent definition. A skill is a reusable, filesystem-based resource of workflows, context and best practices, and Claude Managed Agents accepts a list of them in the `skills` array passed to `agents.create()`. Agent creation uses the beta `managed-agents-2026-04-01`.

**What does the call look like in the Python SDK?**

```python
agent = client.beta.agents.create(
    name="Financial Agent",
    model="claude-opus-5-6",
    system="You are a financial analysis agent.",
    skills=[
        {"type": "anthropic", "skill_id": "xlsx"},
        {"type": "custom", "skill_id": "skill_abc123", "version": "latest"},
    ]
)
```

**Can Anthropic's skills and my own share one list?**
Yes. The call above holds one of each, and the `type` field tells them apart.

**What goes in `skill_id` for a pre-built skill?**
The skill's name. With `type` set to `"anthropic"`, values such as `"xlsx"`, `"docx"`, `"pptx"` and `"pdf"` select the skills for Excel, Word, PowerPoint and PDF tasks.

**And for a skill my organization created?**
Set `type` to `"custom"` and supply the ID from the Skills API, for example `"skill_abc123"`. The Skills API, which manages custom skill definitions, is out of beta and needs no beta header.

**Only the custom entry has a `version`. Is the field reserved for custom skills?**
No. Both kinds accept it and neither requires it. The value is either `"latest"` or a specific version number, and leaving it out means `"latest"`. The `xlsx` entry above therefore resolves to the latest version, just as the custom entry does.